Priya followed the Claude Agent SDK quickstart in Python and watched her agent fix two crashes in `utils.py`. Now she wants those functions documented, and she assumes that means writing a second program.

The agent she already has can do it. In the Claude Agent SDK, the `prompt` argument of `query` states the task, and Claude works out which tools to use. She changes that one string and keeps her options:

```python
import asyncio
from claude_agent_sdk import query, ClaudeAgentOptions


async def main():
    async for message in query(
        prompt="Add docstrings to all functions in utils.py",
        options=ClaudeAgentOptions(
            allowed_tools=["Read", "Glob"],
            permission_mode="acceptEdits",
        ),
    ):
        print(message)


asyncio.run(main())
```

This shortened loop prints raw message objects. Two other prompts suit the same setup: "Add type hints to all functions in utils.py" and "Create a README.md documenting the functions in utils.py".